**Why did Claude miss some of our MCP tools on the first message in a self-hosted session?**

*We run Claude Code cloud sessions on our own runners. Claude couldn't see one server's tools on the first reply, but they showed up afterward. Do I have to restart something?*

No restart is needed. In a self-hosted environment (public beta on Team and Enterprise plans), a Claude Code session waits only briefly for MCP servers that are still connecting. It does so at two separate points: once during session startup and once at the first turn. When a server misses a wait, its tools are absent as the first turn begins, and they become available later without any action from you as the operator.